**Q: So once my Zoom RTMS stream is up and running, is there anything I can actually ask for along the way, or do I only sit and receive?**

You can take some actions while the stream runs. The RTMS lifecycle described in the Zoom plugin for Claude includes a stage of control-plane actions, meaning messages that manage the stream as opposed to the media data itself. It names three: `EVENT_SUBSCRIPTION`, `VIDEO_SUBSCRIPTION_REQ` and `STREAM_CLOSE_REQ`. All three are optional. In the plugin's flow, they come during the stream, after media data has begun arriving and heartbeats are being answered, and before the `.rtms_stopped` event that leads to closing sockets and cleaning up.